**We cached a Claude Tag channel ID in our database months ago and now it 404s. I thought those IDs were permanent?**

They are stable, though not permanent. In the Claude API's beta Claude Tag endpoints, a Slack channel's `id` starts with `slch_` and stays the same for as long as the channel is set up, with one exception: a channel that is not configured can get a new one. A channel that is removed and set up again also receives a new `id`. The old identifier keeps returning 404, so look the channel up by its Slack identifiers, `channel_id` and `workspace_id`, to find the new one. The `created_at` time does not change as long as `id` does not.